The Files API on a self-hosted Claude Managed Agents server is off after installation, and you can't upload files until you set it up. Limits remain after setup: clients can't download uploads, and workers that you start yourself don't get files. On Kubernetes there is one more step, because sandboxes get files only after you also turn on copying.